Token counts look comfortable for a furniture-restoration marketplace that asks Claude to describe an antique from a seller's full photo gallery. Small galleries go through, but the largest ones don't, and the developer keeps rechecking token math that turns out to be fine.

The number to check is the size of the request. The marketplace uses Claude Models on Google Cloud (Google managed), and Agent Platform limits request payloads to 30 MB. With many images or large documents, a request might reach that limit before it reaches the token limit, so even a model with a 1M-token context window doesn't lift it.

Pointing Claude at hosted photos isn't a way around the cap, because this offering supports neither URL sources for images and documents nor the Files API. Measure each payload before sending and keep it within 30 MB.